**One temperature value, six outcomes: a comparison for the `anthropic` Python SDK 1.x**

The sampling parameters `temperature`, `top_p` and `top_k` are absent from the 1.x method signatures. As keyword arguments they raise `TypeError` on `messages.create()`, `.stream()` and `.parse()`, on the matching `beta.messages` methods, and on `beta.messages.tool_runner()`. A value can still reach the Claude API through `extra_body`, a dict that the SDK merges unchanged into the request JSON. What happens next is up to the API version and the model.

| How the value is sent | API version | Model | Outcome |
|---|---|---|---|
| Keyword argument | any | any | `TypeError` from the SDK |
| In the request JSON | `2026-10-21` | any | Rejected |
| In the request JSON | `2023-06-01` | Opus 4.7 and later | 400, even for the default value |
| In the request JSON, non-default value | `2023-06-01` | Claude Sonnet 5.6, Sonnet 5.5, Sonnet 5, Haiku 5.5 | Rejected |
| In the request JSON | `2023-06-01` | Opus 4.6, Sonnet 4.6, Haiku 4.5, Opus 4.5 (until its retirement on 2027-01-22) | Accepted |
| In the request JSON | `2023-06-01` | Older models still served on Amazon Bedrock or Google Cloud Vertex AI | Accepted |

Bedrock and Vertex AI decide their own retirement dates, so the last row lasts only as long as the platform serves the model.

The two accepting rows are the only ones where this rewrite is an option:

```python
# 0.x
client.messages.create(..., model="claude-sonnet-4-6", temperature=0.2)

# 1.x
client.messages.create(..., model="claude-sonnet-4-6", extra_body={"temperature": 0.2})
```

An accepting model and version `2023-06-01` are two of three conditions. The third is that the code visibly relies on the setting. Without it, the usual fix applies and the argument is deleted.